A real estate agent opens a listings panel on her phone during a showing. The layout assumes a desktop width, the price details only appear on hover, and the bottom edge hides behind the message box.

Each fault maps to a field of the host context that an MCP app widget reads through `app.getHostContext()` in `@modelcontextprotocol/ext-apps`, called after `connect()`. The messaging reference in Anthropic's `build-mcp-app` skill describes them this way:

- `containerDimensions.{maxHeight,width}` gives the size to render to, instead of hard-coded pixel values.
- `deviceCapabilities.touch` signals when to switch hover-only affordances to tap, using `pointerdown`.
- `safeAreaInsets` supplies padding for notches or the composer overlay.

Her developer sizes the layout from `containerDimensions`, reveals the price details on tap for touch devices, and pads the edges with `safeAreaInsets`.